A call from the Anthropic PHP SDK that fails with a 5xx and is retried twice passes through your wrapper code three times, once per HTTP attempt. On each pass the error arrives as a response you can inspect or replace, since the SDK holds back its typed exceptions until the whole chain returns. The same goes for a 4xx. This is how middleware behaves: it sits inside the SDK's retry loop, and its `$next` closure returns a response for every HTTP status.

```php
$logAttempt = function (RequestInterface $request, \Closure $next): ResponseInterface {
    echo 'attempt', PHP_EOL; // printed again on each retry

    return $next($request);
};
```